**A tutoring chat I built went fine for ten turns, hit one refusal, and hasn't produced an answer since, even to "thanks". Is the user blocked or something?**

The cause is in the conversation history. As long as the declined turn is still part of the conversation you send, the same Claude model keeps returning refusals, however mild the newest message is.

You have three ways out on the Claude API:

- Take the declined turn out of the conversation.
- Rephrase that turn.
- If you retried the request on another model and it answered, carry on with that model.

Message threads are handled differently. If your chat runs in a message thread, start another thread.